**`./app/[slug]` as a Claude Code sandbox path**

An entry such as `./app/[slug]` in one of Claude Code's `sandbox.filesystem` lists allows or blocks a directory whose real name contains brackets. The name is written exactly as it appears on disk. Because the entry covers everything under the directory, it takes no trailing `/**`. The `app/[slug]` directory must exist at the moment the sandboxed command starts, on macOS, Linux, and WSL2 alike.

```json
{
  "sandbox": {
    "filesystem": {
      "denyWrite": ["./app/[slug]"]
    }
  }
}
```

On macOS, these brackets also act as a one-character pattern that matches paths such as `app/s`.